**Worked example: rewriting a PHP service's settings for Google managed Claude**

A PHP service calls Claude Haiku 4.5 through Claude Models on Google Cloud (Anthropic managed). The team wants a second deployment on Claude Models on Google Cloud (Google managed) and writes down what the first one uses:

```text
SDK client:  Anthropic\GoogleCloud\Client
Model ID:    claude-haiku-4-5-20251001
Location:    global
Credentials: Application Default Credentials
```

**Client.** The SDK family stays, because both offerings use the Anthropic SDK for the language. Only the class changes: PHP's Google managed counterpart is `Anthropic\Vertex\Client`. A Ruby service would go from `Anthropic::GoogleCloudClient` to `Anthropic::VertexClient`, and a C# service from `AnthropicGoogleCloudClient` to `AnthropicVertexClient`.

**Model ID.** Claude Haiku 4.5 is earlier than Claude 4.6, so Google managed writes `@` in place of the hyphen before the snapshot date. A Claude 4.6 or later model would need no edit, as both offerings use its Claude API ID.

**Location.** Anthropic managed uses `global`. Google managed offers a global, multi-region or regional endpoint, on the Agent Platform hosts `aiplatform.googleapis.com`, `aiplatform.us.rep.googleapis.com`, `aiplatform.eu.rep.googleapis.com` and `{region}-aiplatform.googleapis.com`. The team keeps a global endpoint.

**Credentials.** Both offerings take Google Cloud credentials, Application Default Credentials included. Access is granted per offering through its own IAM roles, so the new deployment needs its own grant.

```text
SDK client:  Anthropic\Vertex\Client
Model ID:    claude-haiku-4-5@20251001
Location:    global endpoint
Credentials: Application Default Credentials
```

Charges for both deployments appear on the Google Cloud bill.